**What carries over, and what it costs, when a refused Claude request is retried**

Moving a declined request to another Claude model raises a question about reasoning and a question about billing, and the two meet in the conversation's `thinking` and `redacted_thinking` blocks.

Reasoning doesn't transfer to a permitted fallback model. None of them can read the thinking of the model that declined, so the answer is produced without it. Sending the blocks is harmless all the same: the API discards whatever a model can't read, returns no error and bills nothing for the discarded blocks. Developers who use server-side or client-side fallback have this handled for them.

In your own retry, the treatment depends on whether you send a credit token to redeem fallback credit. With a token, the blocks go back exactly as they were, even though the fallback model won't read them, because stripping them fails the match with the refused request. That retry is also limited to a permitted fallback model of the requested model, omits `fallbacks`, and changes only what the fields-that-must-match rules allow. Without a token, the retry may go to any model, and the blocks may be kept or removed. They should be kept when the chosen model can read them.

Claude Haiku 5.5 always takes the tokenless path. It has no fallback credit and no server-side fallback: `fallbacks: "default"` leaves a declined request declined, and a list returns a 400 error. A retry after its refusal pays the full price of writing the fallback model's cache. Some models do read Claude Haiku 5.5's blocks, so a retry on one of them should leave the blocks in.